**File transfers that can go without a prompt**

File transfers in Claude Code (beta) force a permission prompt only before the first transfer from your computer to each claude.ai connector other than Google Drive, Gmail and Microsoft 365. Any other file you send can go unprompted, as far as your permission mode and permission rules allow. This covers files sent in later sessions on the same computer, plus every upload to Google Drive, Gmail and Microsoft 365.